**Who made "AI Fluency for small businesses"? I'm curious whether real small businesses were involved, and what license it's under.**

Two real small businesses were partners in this Claude Academy course. It was created in partnership between Anthropic, PayPal, Prospect Butcher Company, and MAKS TIPM Rebuilders. Prospect Butcher Company is a Brooklyn butcher shop and MAKS TIPM Rebuilders is an automotive power-module rebuilder; these two are featured throughout the course, each using AI to grow. As for rights, the course is copyright 2026 Anthropic and is released under the CC BY-NC-SA 4.0 license.